**`SpendLimitIncreaseRequest`: the response of a denial**

`SpendLimitIncreaseRequest` is the object that the Claude API's Deny Spend Limit Increase Request endpoint returns. It describes the request for a higher spend limit in ten fields: `type`, `id`, `actor`, `created_at`, `period`, `resolution`, `resolved_at`, `resolved_by`, `spend_summary` and `status`. The value of `type` is `"spend_limit_increase_request"`. Four of the fields can be `null`: `resolution`, `resolved_at`, `resolved_by` and `spend_summary`.